**One key is enough to start**

A single key-value pair gives Claude all 17 desktop actions of computer use, from taking screenshots to typing. Anything beyond it is optional, and there are only three such extras: per-action settings (`configs`), a prompt caching breakpoint (`cache_control`) and the caller list (`allowed_callers`), which can be nothing other than `["direct"]`. The mandatory pair is the `type` parameter, so the minimal entry in a request's `tools` array is `{"type": "computer_toolset_20260801"}`.